**Q: One of my Claude Code skills has `context: fork`, and after an update it started running in the background. How do I stop that for just this skill?**

Claude Code 2.1.218 (July 22, 2026) changed skills with `context: fork` to run in the background by default. The opt-out is per skill: add `background: false` to that skill alongside the existing line.

```yaml
context: fork
background: false
```

Other skills that set `context: fork` keep the background default unless you add `background: false` to each of them too.